Exactly one associated open deal makes the choice of deal unambiguous, so fuzzy matching is unnecessary. The route to that deal runs through the person: the external contact's email address from the thread is looked up in HubSpot, and the open deals tied to the resulting contact are found next. This is step 3, resolving contact and deal, in the happy-path example of logging an email thread that comes with the crm-autopilot skill of Anthropic's small-business plugin.